An engineering consultancy decides who may do what in self-hosted Claude Managed Agents through a permissions service it wrote itself, in place of the built-in roles. Several rules block contractors from specific operations. The team wants those blocks to hold after upgrading to 0.20.0.

Such a service is an authorization service, also called a policy engine, and it needs updating before the servers. Release 0.20.0 gives some actions new names and divides others into narrower actions. A deny rule written for an old name has no effect on the new name, so access can widen silently.

The team finds the table of names by searching the documentation in the new archive for `authorizer@v1`, then adds the new names to its rules and grants. The old names remain alongside them for as long as a rollback is possible, since the old release still uses them.